Opus 5.6, the Claude model with the ID `claude-opus-5-6`, accepts text and images and replies in text. Its context window holds 1M tokens, and its output is capped at 128K tokens, a figure that is the synchronous Messages API limit. Two cutoffs are given for Claude Opus 5.6, and they coincide: October 2026 is its training data cutoff and also its reliable knowledge cutoff, meaning the date through which its knowledge is most extensive and reliable.